**Q: Claude Desktop on 3P is one application, so it has one proxy setting for all its traffic, right?**

No. Three parts of Claude Desktop on 3P make most of its network connections, and they do not all resolve the proxy the same way:

1. **The app** is the Claude Desktop window itself.
2. **The agent** is the Claude Code engine, which the app runs for every session in the Claude tab and the Code tab.
3. **The sandboxed shell** is the isolated environment that executes the commands the agent runs in a task, such as `curl`, `pip` and `npm`.

When something can't connect, first work out which part made the request. A `pip` command in a task runs in the sandboxed shell, for example, and on Linux no OS proxy settings reach that shell.